Anthropic's financial services guide to building autonomous AI agents opens its implementation roadmap with Phase 1, "Prove value with a pilot." For this phase the guide tells institutions to pick their battle carefully by choosing a problem that is painful but contained. It names equity research support and tier-1 customer inquiries as problems that work well, and it warns against anything touching core trading systems initially.